A veterinary scheduling service uses Claude to draft appointment reminders. Its developer has been estimating the monthly bill by multiplying reminders sent by a guessed price, and now wants the real volume and the real dollars.

The Usage and Cost Analytics API on Claude Platform answers these with two separate endpoints. `GET /v1/organizations/analytics/usage` returns token counts and request counts, which covers volume. `GET /v1/organizations/analytics/cost` returns cost in USD, which replaces the guess.

This API is in beta. Whichever endpoint the developer calls, every request must carry two headers. One is the beta header:

```text
anthropic-beta: analytics-usage-cost-2026-08-24
```

The other is an `anthropic-version` header. A hand-written HTTP client has to add both headers to the usage call and to the cost call alike.